A sales dashboard should answer which region earned the most. The developer has a SQL tool and wants Claude to query each region from a script.

Programmatic tool calling on the Claude API lets Claude call tools from code it runs in a container. With the Python SDK and `claude-opus-5-6`, pass two tools:

```python
client = anthropic.Anthropic()

response = client.messages.create(
    model="claude-opus-5-6",
    max_tokens=4096,
    messages=[{"role": "user", "content": "Which region had the highest revenue: West, East, or Central?"}],
    tools=[
        {"type": "code_execution_20260120", "name": "code_execution"},
        {
            "name": "query_database",
            "description": "Execute a SQL query against the sales database. Returns a list of rows as JSON objects.",
            "input_schema": {
                "type": "object",
                "properties": {"sql": {"type": "string", "description": "SQL query to execute"}},
                "required": ["sql"],
            },
            "allowed_callers": ["code_execution_20260120"],
        },
    ],
)
```

The first entry is the required code execution tool, version `code_execution_20260120` or later. On the second, `allowed_callers` is what makes `query_database` callable from within code execution.